No workforce reduction followed a 71% support automation rate at one customer service company, according to its CTO. Human support agents moved on to more ambitious tasks than repeatedly explaining why someone cannot log in. The statement comes from Marcin Gwizdała of Tidio, maker of the Claude-powered Lyro agent, and appears in Anthropic's customer story about the company.